**Q: I keep seeing "extended thinking" mentioned for Claude on Vertex AI. I'm new to this. What does it actually do?**

Extended thinking is Claude's advanced reasoning feature. It gives the model time to think through a complex problem before it generates its response. When you enable it, Claude also produces a visible thinking process, which you or your users can examine to understand how the model approached the query. Anthropic's Claude Academy course "Claude with Google Cloud's Vertex AI" teaches it as an option that you switch on through the API parameters. Two trade-offs come with it: you are charged for all tokens generated during the thinking phase, and the additional processing time increases response latency.